"Claude Code is not just a tool—it's part of our AI journey." This statement places Anthropic's AI coding product within a company's wider adoption of AI. The company is Rakuten, which is weaving AI through its business operations under a strategy it calls "AI-nization." Anthropic's case study on Rakuten records the quotation, and the speaker was Manoj Desai, Manager at Rakuten's AI Empowerment Section.